**Where does the credential go when requesting a consistency proof from the Access Transparency log, and which key is it?**

Put your Compliance API key in the `x-api-key` header. The transparency log (beta) is read with the same key and scope as the Activity Feed. This request asks for proof that the latest signed checkpoint extends an earlier one of tree size 1180:

```bash
curl --fail-with-body -sS -G \
  "https://api.anthropic.com/v1/compliance/transparency_log/consistency" \
  --data-urlencode "from=1180" \
  -H "x-api-key: $ANTHROPIC_COMPLIANCE_ACCESS_KEY" \
  -H "anthropic-version: 2026-10-21"
```

Replace 1180 with the tree size of the checkpoint you kept. The JSON response has `type`, `hashes`, and `checkpoint`. Endpoints and response shapes can change during the beta.